**A coworker told me Haiku doesn't get its own upgrade write-up and that I should just follow the Sonnet one. We want our ticket router on Claude Haiku 5.5. Is that right?**

Your coworker is mistaken. Claude Haiku 5.5 has a dedicated document in the Claude Platform documentation, the "Claude Haiku 5.5 migration guide", and it is the one that covers moving to that model from an earlier Claude version. The "Claude Sonnet 5.6 migration guide" is a separate guide for a different target model. Use the Haiku guide for your ticket router. You can find it on the "Migration guides" page, listed alongside the guides for Claude Opus 5.6, Claude Sonnet 5.6, and Claude Fable 5.2 with Claude Mythos 5.2.